**No carry-over of capabilities between MCP requests**

If a Model Context Protocol (MCP) client declared several optional capabilities on one request and none on the next, the server has to treat the second request as coming from a client with no optional features. SEP-2575 (Final, created 2025-06-18) forbids servers from deducing capabilities out of prior requests. The way a client says "no optional capabilities" is to send this empty object in `_meta`:

```json
{ "io.modelcontextprotocol/clientCapabilities": {} }
```

Protocol changes after the proposal's finalization are found in the current specification.